The Commit Commands Plugin is Anthropic's plugin that automates git operations with the slash commands `/commit`, `/commit-push-pr` and `/clean_gone`. On installation, its README states that the plugin is included in the Claude Code repository and that the commands are automatically available when using Claude Code.